`IMeetingServiceEvent` is a Zoom Windows SDK interface that a meeting listener class derives from. The Windows build-errors guide in the Zoom plugin for Claude gives a listing for SDK v6.7.2.26830 in which eight methods are marked as required by all versions, so each needs an override:

```cpp
class MyMeetingListener : public IMeetingServiceEvent {
public:
    // Required by ALL versions
    void onMeetingStatusChanged(MeetingStatus status, int iResult) override;
    void onMeetingStatisticsWarningNotification(StatisticsWarningType type) override;
    void onMeetingParameterNotification(const MeetingParameter* param) override;
    void onSuspendParticipantsActivities() override;
    void onAICompanionActiveChangeNotice(bool isActive) override;
    void onMeetingTopicChanged(const zchar_t* sTopic) override;
    void onMeetingFullToWatchLiveStream(const zchar_t* sLiveStreamUrl) override;
    void onUserNetworkStatusChanged(MeetingComponentType type, ConnectionQuality level, 
                                   unsigned int userId, bool uplink) override;
    
    // Required when WIN32 is defined
    #if defined(WIN32)
    void onAppSignalPanelUpdated(IMeetingAppSignalHandler* pHandler) override;
    #endif
};
```